**Repository grants in Claude Tag**

A repository grant in Claude Tag is an admin's decision to make a GitHub repository available to the Slack channels that need it. Questions about that repository's code work only in the channels that received the grant. Inside those channels, the default is open: anyone can ask `@Claude` about the code. An admin who wants a narrower audience can restrict who can use Claude.